**Briefing: what to expect from icd10-cm-skill output**

*Subject.* The icd10-cm-skill is one part of Anthropic's Claude for Healthcare plugin, published in the anthropics/healthcare GitHub repository as `plugins/healthcare/skills/icd10-cm/SKILL.md`. Given a clinical note, it extracts the billable ICD-10-CM diagnosis codes in the manner of a professional coder building the claim.

*When it applies.* Its description lists requests such as "code this chart", "what diagnosis codes apply", "assign ICD-10 codes" and "code this encounter", along with any task that turns clinical documentation into claim-ready diagnosis codes.

*Expect a short list.* The skill states that a correctly coded outpatient encounter usually has 1 to 4 codes. If a draft runs longer, the skill reads that as coding the patient's problem list rather than the encounter, and it directs Claude to remove anything not actually evaluated, managed or treated at the visit.

*Expect one code per diagnosis.* The skill says most miscoding occurs when choosing specificity, and it tells Claude not to hedge there. Sibling codes, candidate alternatives, and a category listed with its children are all ruled out for the same diagnosis. Claude is to commit to the single code the documentation supports. When two codes seem equally plausible, the skill treats the documentation as undetailed and picks the unspecified code.

*Do not expect external-cause codes by default.* Codes in the range V00–Y99 record how an injury happened. According to the skill, outpatient claims rarely carry them and most payers don't require them, because the injury code itself carries the claim. They are included only where the setting or payer specifically requires external-cause reporting.